**Q: I read that people started handing whole tasks to Claude far more often, and that it was established that better models caused it. Is that accurate?**

The rise is real, but the cause was left open. Anthropic's 2025 Economic Index found that directive conversations, in which users delegate complete tasks, jumped from 27% to 39% over eight months. That marked the first time automation usage exceeded augmentation. The 2026 State of AI Agents Report mentions two possible drivers, improving model capabilities and users learning to trust delegation, without choosing between them. It does call the direction clear: enterprises are moving toward full task handoff, and the shift from augmentation to automation is accelerating.